Timing decides where a tool's definition belongs in a Claude API conversation that uses the `inline-tools-2026-09-15` beta. A reporting tool planned from the start but needed only near the end goes in the first request's `tools` array marked `defer_loading: true`, and a later message reveals it by reference. A tool that did not exist at the start, or one with a revised schema, is defined by value in a message. Computer use and browser use are excluded from in-message definition while the beta lasts; for those two, the route is a `tools` declaration followed by an addition by reference.